A clinic's scheduling integration with Zoom stopped behaving overnight, and Rafael, the support engineer on call, wants a record of the API calls and webhooks tied to the app.

The Zoom Marketplace API exposes two kinds of logs for an app, each at its own path. The Zoom plugin in Anthropic's `knowledge-work-plugins` repository lists both under the App tag:

```
GET /marketplace/apps/{appId}/api_call_logs   Getapicalllogs
GET /marketplace/apps/{appId}/webhook_logs    getWebhookLogs
```

The first gets API call logs, and the second gets webhook logs. Both are scoped by the `{appId}` in the path, so Rafael substitutes the app's ID and sends the requests to the base URL `https://api.zoom.us/v2`. Because Zoom defines scopes per operation, the plugin advises checking each operation's Zoom API Hub page for the exact scopes before implementing the calls.